# Troubleshooting: `canUseTool` is skipped for an `always_ask` tool

**Applies to:** the TypeScript Claude Agent SDK.

**Symptom:** A custom tool has `permission_policy: "always_ask"`, yet some of Claude's calls run without reaching your `canUseTool` callback. The policy is meant to stop `allowedTools` from approving that tool so its calls can reach the callback. Its counterpart, `always_deny`, blocks Claude's calls to the tool.

**Check the language and version.** `permission_policy` is available only in TypeScript, from Agent SDK v0.3.301 onward.

**Check where the entry sits.** It goes in a `tools` array on the config object returned by `createSdkMcpServer()`. The `tools` option you pass into that function lists the tool definitions and is the wrong place for it.

**Check the permission mode.** In `auto` or `plan` mode, the auto mode classifier can approve some `always_ask` calls in place of your callback. The annotation `destructiveHint`, which says a tool may perform destructive updates, normally defaults to `true`. For `always_ask` calls, however, leaving it unset counts as `false`. Writing `destructiveHint: true` explicitly keeps the classifier from approving those calls.

This setup handles both the placement and the hint:

```typescript
import { tool, createSdkMcpServer } from "@anthropic-ai/claude-agent-sdk";
import { z } from "zod";

const getTemperature = tool(
  "get_temperature",
  "Get the current temperature at a location",
  { latitude: z.number(), longitude: z.number() },
  async (args) => ({ content: [{ type: "text", text: `...` }] }),
  { annotations: { destructiveHint: true } }
);

const weatherServer = createSdkMcpServer({
  name: "weather",
  version: "1.0.0",
  tools: [getTemperature]
});

const mcpServers = {
  weather: {
    ...weatherServer,
    tools: [{ name: "get_temperature", permission_policy: "always_ask" as const }]
  }
};
```

Pass this object as the `mcpServers` option of `query()`, alongside your `canUseTool` callback.